# Prompt Review: Improving a Claude Motion Request

Claude Motion, in beta on Claude's Team and Enterprise plans, makes short animations. Claude takes the prompt and builds an artifact from the Motion template, writing code that animates text, charts, shapes, and images so that the result plays like a short video. The prompt is what Claude builds from, which makes it worth reviewing.

## The draft

> "Make an animation about setup."

## Review comments

1. **Audience is missing.** State who will watch it.
2. **Setting is missing.** State where it will play.
3. **Length is missing.** A rough duration is enough.
4. **Nothing is attached.** Add the report, data, or images Claude should use, so the animation comes from your own content.

## The revision

> "Make a short walkthrough of the setup steps for new customers. It will play during our onboarding call and should run about 45 seconds. Use the attached setup guide and screenshots."

This version names the viewers (new customers), the venue (the onboarding call), and the length, and it supplies real material.

## Where to submit it

The revised prompt can go in through either starting point.

- **A chat.** Ask Claude for the animation in any conversation. Selecting "Output" in the message box and choosing "Motion" is another way to request one.
- **The Artifacts tab.** Go to the tab, select a Motion template, and describe the animation there.

A similar request for a sales audience might begin, "Animate how our pricing plans compare, for the sales kickoff," with the pricing data attached and a target length added.